A biotech company's lab-records tool imports researchers' Claude Science desktop activity. Its maintainer notices records nobody remembers starting, plus one long conversation split in two, and opens a bug ticket about duplicates.

Nothing is broken. The Compliance API, available to Claude Enterprise organizations, lists sessions from users' machines at `GET /v1/compliance/apps/sessions/local`, where this app's sessions carry the `product_surface` value `claude_science`. That list can hold separate sessions for work the app does in the background, such as naming a conversation. Newer app versions add the reviewer and delegation tracks to that background work. Older versions place some of it inside the conversation's own transcript as extra messages. Separately, a conversation that continues across certain app updates shows up as two sessions.

All of these patterns are expected, so the import tool should not assume that one researcher conversation equals one session, or flag the extras as errors.